# Translator A and Translator B compared

The stress-test prompt of Anthropic's Claude Code Migration Kit (`prompts/03-stress-test.md`) checks a migration's rulebook with a bakeoff: two translators port the same few files, each in its own context and its own workspace.

| | Translator A | Translator B |
|---|---|---|
| Workspace | A throwaway worktree on a branch that never merges | A scratch directory outside the repo |
| What it works from | The rulebook, followed to the letter | Only copies of the files to be ported |
| Approach | Cites the rule behind every nontrivial choice | Writes as a fluent engineer of the target language would, natively |
| Relation to the rulebook | Flags its silences inline and does not invent policy | Must never see it or learn that it exists |

Translator B's directory is deliberately not a checkout. A checkout would put the rulebook and inventory on disk where B could find them, and the prompt says that one glimpse ends B's use as a baseline.

A third context, the diff inspector, sees everything. Both outputs first pass through the target language's formatter, so style noise never reaches the inspector. Each difference left over becomes one row holding three things:

- the quoted lines from both versions;
- the rule section that the difference indicts, or the gap it exposes where the rulebook was silent;
- a verdict backed by evidence: rulebook right, native right, both defensible, or both wrong.

One condition limits the method. The prompt is meant only for structure-preserving migrations, where architecture and data structures stay the same and the language changes. If the project is a redesign, the bakeoff ends up measuring that redesign instead of the rules, and the prompt is not valid.